**The error model of Create External Storage**

Create External Storage is the Claude API method that registers an Amazon S3 or Google Cloud Storage bucket owned by the organization. It is reached at `POST /v1/organizations/external_storage` and is in beta, so each request sends `efs-2026-10-01` in the `anthropic-beta` header.

A failed call can be read at two levels. The HTTP status gives the broad class of failure, and a named code in the body, stored at `error.details.error_code`, gives the specific one. The named codes are in addition to the general HTTP errors that every method of the API can return, so the list below does not cover every possible failure.

Nine named codes are spread over four statuses. Status 400 holds six of them: `access_transparency_required`, `grant_required`, `organization_not_eligible`, `provider_not_allowed`, `unsupported_region` and `user_profile_not_found`. A program that looks only at the status cannot tell these six apart.

Each of the other three named codes has a status to itself. Status 403 accompanies `sandbox_egress_restricted`, status 409 accompanies `storage_already_registered`, and status 503 accompanies `authorization_check_unavailable`.

The 409 case concerns a duplicate. Suppose an organization registered `acme-safety-retention` earlier, never deleted that External Storage, and now submits the same bucket again. The second call returns `storage_already_registered`. The existing record can be found by listing the organization's External Storage.